Someone installing Claude Code on a Windows machine has to match the install command to the shell in front of them, because PowerShell and CMD each get a different one. In a CMD window, the command downloads a batch script, runs it and deletes it:

```batch
curl -fsSL https://claude.ai/install.cmd -o install.cmd && install.cmd && del install.cmd
```

From a PowerShell window, the script is downloaded with `irm` and piped to `iex`, which runs it:

```powershell
irm https://claude.ai/install.ps1 | iex
```

The file names mark the difference: `install.cmd` serves CMD and `install.ps1` serves PowerShell.